`ListAutoPaging` on `client.Beta.Files`, scoped to a Claude Managed Agents (beta) session through `ScopeID`, can return an incomplete picture just after the session goes idle. Output files can take a few seconds to be listed. With the Anthropic Go SDK, the remedy for an absent output is to run the listing again instead of concluding from the first result that the file does not exist.